Either the SDK or the API can take charge of retrying a refused Claude request, meaning one that safety classifiers on some models declined. If the API does it, the attempt on a fallback model happens inside the original call and a single response comes back; that is server-side fallback. If middleware in an Anthropic SDK does it, using your list of fallback models, the feature is client-side fallback.